`IZoomVideoSDKVideoSource::onPropertyChange` is a Zoom Video SDK callback that passes two things to a custom video source: the list of supported capabilities and a new suggested `VideoSourceCapability`. In the Send Raw Video example for Windows, from the Zoom plugin in Anthropic's knowledge-work-plugins repository, the handler logs the new size and copies the suggested width, height and frame rate into its member variables.

```cpp
void VideoSource::onPropertyChange(IVideoSDKVector<VideoSourceCapability>* support_cap_list,
                                    VideoSourceCapability suggest_cap) {
    std::cout << "Property changed: " << suggest_cap.width << "x" 
              << suggest_cap.height << std::endl;
    m_width = suggest_cap.width;
    m_height = suggest_cap.height;
    m_fps = suggest_cap.frame;
}
```